**Q: I assumed `GetVideoConnQuality` and its siblings in the Zoom Meeting SDK for Windows let me look up any participant's connection. Is that how they work?**

No, they report on the local user only. According to the service quality example in the Zoom plugin for Claude (in Anthropic's `knowledge-work-plugins` repository), the meeting service methods `GetVideoConnQuality`, `GetAudioConnQuality` and `GetSharingConnQuality` take a boolean that selects a direction, not a participant. Passing `true` returns the quality of what the local user is sending, and passing `false` returns the quality of what the local user is receiving.

```cpp
ConnectionQuality sentQuality = meetingService->GetVideoConnQuality(true);
ConnectionQuality receivedQuality = meetingService->GetVideoConnQuality(false);
```

For quality updates about all users in the meeting, the example uses the `onUserNetworkStatusChanged` callback of `IMeetingServiceEvent` instead.